**Q: I'm new to medical billing. How does Anthropic's procedure-coding skill tell CPT codes apart from HCPCS Level II codes?**

The two code sets differ in format and in what they cover. The procedure-coding skill in the anthropics/healthcare repository describes CPT codes as five digits, or four digits followed by F for Category II tracking codes. CPT is used for physician services, procedures and quality measures. HCPCS Level II codes are one letter followed by four digits, and the skill uses them for supplies, devices and non-physician services that CPT does not cover. A code that starts with a letter therefore has the HCPCS Level II shape, while four digits ending in F mark a CPT Category II code.